The `tres-wallets-upload` skill, which belongs to the TRES Finance plugin for Claude Code, checks six networks' on-chain addresses by prefix, suffix, length or encoding:

- STELLAR: starts with `G`, 56 characters.
- RIPPLE: starts with `r`, 25–34 characters.
- CARDANO: starts with `addr1`, longer than 50 characters.
- NEAR: ends in `.near`, or is 64-character hex.
- TON: starts with `EQ` or `UQ`, 48 characters.
- ALGORAND: 58 characters of uppercase Base32.